A freshly fetched copy of Anthropic's Cost Optimization page supplies any per-model figure used when sizing Claude API cost levers. The figures are applied to the workload's own spend components, whether those were measured or estimated, to produce each lever's savings ceiling. Fetching can fail. In that case the ceiling is carried as a relative bucket, such as "largest", "medium" or "small", with no specific number attached.